**Apple App Attest exchanges and API key events in the activity feed**

An attested mobile device may try to obtain Anthropic API credentials by exchanging an Apple App Attest assertion. The Compliance API activity feed logs that attempt with the type `platform_app_attest_authentication`. API keys are tracked under other names: a newly created key appears as `platform_api_key_created`, and an update to a key appears as `platform_api_key_updated`. This request lists the App Attest attempts:

```
GET /v1/compliance/activities?activity_types[]=platform_app_attest_authentication
```